To add an RBAC Group named Engineering from a terminal, a member of a Claude Enterprise organization (the only kind with access) can run one curl command against the Claude API:

```bash
curl https://api.anthropic.com/v1/organizations/rbac_groups -H 'Content-Type: application/json' -H 'anthropic-version: 2026-10-21' -H "Authorization: Bearer $ANTHROPIC_API_KEY" -d '{"name": "Engineering"}'
```

Here `$ANTHROPIC_API_KEY` is passed as a Bearer token, and the JSON after `-d` sets the group's `name`. The call reaches `POST /v1/organizations/rbac_groups`, the beta endpoint known as Create RBAC Group.